An administrator who wants to know which skill, plugin or agent accounts for tokens in Claude Code can group OpenTelemetry metric data by `skill.name`, `plugin.name` or `agent.name`. The same data also splits by model, by team, by individual user and by the token `type` attribute. All of these breakdowns for usage monitoring come from a single Claude Code metric, `claude_code.token.usage`.